Ten tools make up one website-building extension in the Claude marketplace on claude.com. Four begin with "create": create_website, create_page, create_blog and create_client. Two begin with "list": list_websites and list_clients. The remaining four are publish_blog, assign_website, generate_magic_link and allocate_credits. This set of ten belongs to the Lindo AI extension for Claude, whose listing describes Lindo AI as a website builder platform for agencies.